A mention of the C3 inquiry arc or state social-studies standards points to social studies, while phenomena, OpenSciEd or NGSS Performance Expectations point to science. Codes of the RL/RI/RF/W/L kind are CCSS-ELA codes and mark a request as ELA, and CCSS-M codes or IM (Illustrative Mathematics) mark it as math. These are among the subject-routing cues in `k12-lesson-plan-creation`, a skill from Anthropic's anthropics/k12-teacher-skills repository.